The Intercom Integration lets users chat with Claude to identify patterns and debug using Intercom's conversation history and user attributes, managing the workflow from user feedback to bug resolution in one conversation. Anthropic's May 1, 2025 announcement also noted that Fin, Intercom's AI agent, had become an MCP client. MCP is the Model Context Protocol, an open standard connecting AI apps to tools and data. Fin can take actions like filing bugs in Linear when users report issues.